**Experimenting with a dream's `--instructions`**

`--instructions` is the optional steering prompt passed to `ant beta:dreams create`, which starts a Claude Managed Agents dream. The "Agents that remember" workshop (Code with Claude 2026) suggests rerunning with different values in place of its example:

```bash
--instructions "I am attending CwC, and I want to remember what I've learned."
```

It also suggests creating more sessions with the memory store attached and running Dreaming over them. The aim is to see how Claude reorganized the files compared with the live store, how Dreaming modifies the memory, and how that shifts as instructions change.